# Decision guide: will MCP tool search be on in my Claude Code setup?

With tool search on, Claude Code defers MCP (Model Context Protocol) tool definitions and discovers them on demand. With it off, they load upfront. It is enabled by default, so these questions look for the setups that differ.

**Which model are you running?** Claude Opus 4, Claude Sonnet 4, Claude Haiku 4.5, and later models use tool search. An earlier model gets all MCP tools upfront, even with `ENABLE_TOOL_SEARCH=true`.

**Are you on Google Cloud's Agent Platform?** Then the cutoff is Claude Opus 4.5, Sonnet 4.5, or Haiku 4.5. Those models and later ones have tool search on by default, just as on the Anthropic API. Earlier Agent Platform models load everything upfront because their serving stacks reject the required beta header, and `ENABLE_TOOL_SEARCH=true` can't force it.

**Does `ANTHROPIC_BASE_URL` point to an LLM gateway?** The version matters:

- Before v2.1.304, tool search was off there unless `ENABLE_TOOL_SEARCH` was `true`, `auto`, or `auto:N`.
- On v2.1.304 or later, it is on by default. The gateway must forward the `anthropic-beta` header, `defer_loading` tool fields, and `tool_reference` blocks.
- On v2.1.305 or later, a `400` or `422` can lead Claude Code to retry without tool search. If that succeeds, you see nothing and need to do nothing, and MCP tools load upfront. A later attempt to use tool search costs one more rejected request.

**Did you set `CLAUDE_CODE_DISABLE_EXPERIMENTAL_BETAS` yourself in the desktop app's Code tab?** If you sign in to the app with a Claude account, tool search can remain on despite the variable. Setting `ENABLE_TOOL_SEARCH` to `false` as well turns it off in that tab.